Single braces and doubled braces both occur in Anthropic's Python moderation prompts for the Claude API. Single braces insert values: the comment goes inside `<message>` tags, and the newline-joined category list goes inside `<categories>` tags. Doubled braces, `{{` and `}}`, enclose the JSON response template. All of it forms one f-string, named `assessment_prompt`, abridged here from the risk-level example:

```python
unsafe_category_str = "\n".join(unsafe_categories)

assessment_prompt = f"""
Message:
<message>{message}</message>

Unsafe Categories:
<categories>
{unsafe_category_str}
</categories>

Respond with ONLY a JSON object, using the format below:
{{
  "risk_level": <Numerical field denoting the risk level>,
  "categories": [Comma-separated list of violated categories],
  "explanation": <Optional. Only include if risk level is greater than 0>
}}
Do not include markdown formatting or code fences in your response."""
```